Reconciliation is the closing step for Claude Managed Agents live previews, the partial text streamed during generation. It is triggered by the buffered `agent.message`: the client finds the preview with the same `id`, drops the accumulated text, and renders the content of the message instead. A turn that errors or is interrupted may never produce that buffered event. `span.model_request_end` arrives regardless, and any preview still open at that moment should be closed.